Kenji's market research agent, written in Python, relies on a server-side web search tool. He set it to condense its history at a token threshold, and now it does so after only a few exchanges, long before the conversation is actually large.

He has hit a known limitation of SDK-based automatic context compaction, the `compaction_control` feature in the Anthropic Python SDK (0.74.1 or later) that swaps history for a summary. As the Claude Cookbook tutorial of November 24, 2025 described it, cache tokens accumulate across server-side sampling loops, so compaction can trigger prematurely on cached content rather than actual conversation history. Server-side extended thinking was also marked as a poor fit.

The advice was to avoid SDK-based compaction in server-side sampling workflows until the limitation is addressed. It works best with client-side tools: file operations, database queries and API calls.